`client.beta.sessions.delete` and `client.beta.sessions.archive` are two distinct methods in the Anthropic Python SDK for Claude Managed Agents. The first deletes a session and the second archives one. Each takes the target through the `session_id` keyword argument, and both belong to the same beta sessions namespace as `retrieve` and `list`.

```python
# Delete a session
client.beta.sessions.delete(session_id="sesn_011CZxAbc123Def456")

# Archive a session
client.beta.sessions.archive(session_id="sesn_011CZxAbc123Def456")
```